A museum digitizing its collection submits 12,000 catalog records to Claude in one asynchronous job, each preceded by the same long cataloging standard. The developer expected that standard to be processed once and reused by every other record. The results show reuse on some requests and fresh processing on others.

This is expected when prompt caching runs inside the Message Batches API. Prompt caching lets the API resume from a prompt prefix marked with `cache_control`, and it does work on batch requests. Cache hits there are best-effort only, because asynchronous batch requests can be processed concurrently and in any order.

The developer should therefore not budget for a hit on every record. In the usage data, `cache_read_input_tokens` counts tokens retrieved from the cache and `cache_creation_input_tokens` counts tokens newly written to it. The 1-hour cache can help improve the hit count.